The developer role gives view-only access to MCP tunnels in the Claude Console. Someone holding it can open the **MCP tunnels** page and read a tunnel's details but cannot change anything, which rules out archiving. That permanent action, which immediately stops a tunnel from accepting connections, is reserved for the organization's admin role. MCP tunnels route traffic to MCP servers in a private network and are in research preview on Claude Platform, where access must be requested.